A tabletop-game companion app shows a progress meter of tokens spent on the current scene. On some streamed replies from Claude the meter overshoots, because the code runs `total += count` whenever new usage numbers arrive.

In a Claude Messages API stream, `message_delta` events report top-level changes to the final `Message`, and a stream contains one or more of them. The token counts in their `usage` field are cumulative. Each figure already includes what came before it, so it is a running total rather than an increment.

Suppose one `message_delta` reports 40 tokens and a later one reports 95. The correct reading is 95, whereas addition gives 135. The app should overwrite its stored value on each event, `total = count`, and use the figure from the last `message_delta` before `message_stop`.